A warehouse inventory assistant was prototyped in early May 2024 so that Claude could call the company's stock-lookup function when a picker asked about an item. The operations director refused to ship anything that was still labeled beta, and the developer parked the project.

That objection ended within the month. The capability is tool use, and on May 30, 2024, it left beta across the Claude API, Amazon Bedrock, and Vertex AI, with no beta header required. From that date, the developer's requests could use tools on any of those three platforms without sending a beta header.

A related control came on October 3, 2024: setting `disable_parallel_tool_use: true` in the `tool_choice` field ensures that Claude uses at most one tool, which suits an assistant meant to make a single stock lookup per question.